A marina that rents boats wants its chat assistant to greet visitors, explain rental terms, stay on subject and take booking details. The developer tried drafting all the instructions in one sitting. When the assistant later mishandled a greeting, finding the responsible sentence took an afternoon.

Complex prompts for a Claude support agent are best broken into subsections and written one part at a time. For each task, work step by step to define the prompt parts that Claude needs to do that task well. Anthropic's car insurance support example is built this way, piece by piece, and begins with the "Greeting and general guidance" task before moving on to car and electric car insurance information.

The marina can follow the same order, starting with greetings. Debugging also gets easier, because a single part of the overall prompt can be adjusted quickly.